Claude Code and similar apps must sign in again once a member's OAuth tokens for an organization have been ended. In the Claude API, those tokens, the ones issued to that member for the organization making the call, are ended as part of the beta Sign Out User endpoint, which signs the member out of Claude everywhere but keeps their membership.

```
POST /v1/organizations/users/{user_id}/sign_out
```